# How to page through all Managed Agents deployments with curl

This procedure collects deployments from the Claude API's Managed Agents beta when there are more than one response can hold. It uses `GET /v1/deployments` on `api.anthropic.com`, with an API key stored in `ANTHROPIC_API_KEY`.

**Step 1: Make the basic call.**

```bash
curl https://api.anthropic.com/v1/deployments \
    -H 'anthropic-version: 2026-10-21' \
    -H 'anthropic-beta: managed-agents-2026-04-01' \
    -H "Authorization: Bearer $ANTHROPIC_API_KEY"
```

No page size is given here, so the response holds at most 20 deployments, which is the default.

**Step 2: Choose a page size.** The `limit` query parameter caps the number of results on each page. It accepts values up to 100, so `limit=100` needs the fewest round trips.

**Step 3: Read the two response members.** The deployments themselves are in `data`, an array of `BetaManagedAgentsDeployment` objects. Beside it sits `next_page`, an opaque cursor such as `page_MjAyNS0wNS0xNFQwMDowMDowMFo=`.

**Step 4: Send the cursor back.** Copy the `next_page` value into the `page` query parameter without changing it:

```bash
curl -G https://api.anthropic.com/v1/deployments \
    --data-urlencode 'limit=100' \
    --data-urlencode "page=$NEXT_PAGE" \
    -H 'anthropic-version: 2026-10-21' \
    -H 'anthropic-beta: managed-agents-2026-04-01' \
    -H "Authorization: Bearer $ANTHROPIC_API_KEY"
```

Here `NEXT_PAGE` is a shell variable that holds the cursor from the previous response.

**Step 5: Stop at null.** Repeat steps 3 and 4 until `next_page` comes back as null, which signals that no more results exist. With 250 deployments and full pages, `limit=100` takes three requests, while the default of 20 takes thirteen.